An agent that calls tools, runs code and adjusts its thinking settings can be built on Claude Platform on AWS with what a Claude API developer already knows. Every tool use capability is there. The effort parameter and adaptive thinking keep their Claude API parameters, and so does extended thinking, though only on models that support it. For running code, the place is Anthropic's managed sandbox and the means is the code execution tool.